Reading a figure, cutting out the part that matters, and then checking the finding against the picture itself: when Claude Fable 5.1 can cycle through these three steps, it does its best work on complex visual material. A dense chart is the typical case. If answers about such images miss detail, give the model tools that let it crop and zoom, so that it can run this analyze, crop, and verify loop iteratively.